**Q: Claude Code Bash spans: can I see what kind of command ran without logging the full command line?**

Yes, on Claude Code v2.1.268 or later. For Bash calls, the `claude_code.tool` span in the OpenTelemetry traces (beta) has two attributes that need no gating variable:

- `bash_command_class` is a category from a fixed list, such as `vcs` or `package_manager`.
- `bash_argv0` is the program name, such as `git`.

Both describe the command's first program after wrappers such as `sudo`, so a `git` command run through `sudo` is described as `git`. When the program isn't on the fixed list, both attributes say `other`, which means `bash_argv0` won't reveal arbitrary program names. If Claude Code can't parse the line, `bash_command_class` is `unparsed`.